**The `updates` array of `environment_updated`**

In the Claude Compliance API (`GET /v1/compliance/activities`), the `updates` array belongs to the `environment_updated` activity and holds the field-level changes made to an environment. Every entry is one of nine object kinds, told apart by its `type` value:

- `name`
- `description`
- `visibility`
- `network`
- `metadata`
- `init_script`
- `environment_variables`
- `packages`
- `products`

The matching object names are `Name`, `Description`, `Visibility`, `Network`, `Metadata`, `InitScript`, `EnvironmentVariables`, `Packages` and `Products`.